# The SRE / Incident Response Agent in Anthropic's agent-sdk-workshop

Anthropic's `agent-sdk-workshop` repository contains a breakout exercise, kept under `02-breakouts/sre-agent`, called the SRE / Incident Response Agent. SRE stands for site reliability engineering. Participants build an assistant for the engineer who is on call, and the assistant takes over the first five minutes of incident response. It investigates production alerts, correlates metrics with deploys, and walks through runbooks, which are written procedures for handling a known kind of problem.

The exercise centers on a single incident. An error-rate alert is firing on the checkout service, and a deploy went out 20 minutes ago. A runbook exists for exactly this situation. The agent has to connect these three pieces of evidence and then tell the human on-call what to do.

All of the evidence is mock data, and it comes in five kinds:

1. **Service status**, which covers health state, dependencies and recent deploys.
2. **Alerts**, meaning the ones that fired recently.
3. **Metrics**, supplied as time-series data.
4. **Runbooks**, one of which matches the checkout incident.
5. **Past post-mortems**, the write-ups of earlier incidents, which let the agent check whether the problem has occurred before.

For participants who finish the breakout and want to move beyond mock data, the recommended next step is in a different repository. The `observability_agent` example in `anthropics/claude-cookbooks`, found at `claude_agent_sdk/observability_agent`, has real GitHub integration.